Four features stayed the same and three things changed when one Claude Managed Agents example moved from anthropics/claude-cookbooks to anthropics/claude-quickstarts. Someone who set up the old version needs to account for those three differences: how resources are set up and torn down, which configuration file is read and how resource IDs are named, and what the directory is called. The feature set being demonstrated did not change. The example in question is the road trip planner app.